A vice president of engineering has to persuade hesitant teams to adopt an AI coding tool that a handful of keen developers already like. Her draft slide shows a single number: how much code the trial group produced.

Anthropic's guide "How to scale agentic coding across your engineering organization" warns against resting on that figure. Lines of code written, it says, captures activity but not necessarily value. A large count shows that the tool was busy without showing that the business gained anything.

The guide holds that pilots need clear success criteria, and it calls "How do we measure ROI?" (return on investment) a central question for driving adoption beyond early enthusiasts. For the vice president, this means defining what success looks like for the pilot and tracking several indicators, such as task completion time or developer satisfaction, in addition to code volume.